**I rely on the `session.status_idled` webhook to know when my agent needs a tool result. That should catch every pending tool call, right?**

That doesn't hold once async tools are involved. In Claude Managed Agents (beta), `session.status_idled` tells you the agent is awaiting input, but with async tools a tool call can be waiting for your answer while the session's status remains `running`. The webhook might not fire for that call, so a handler that waits for it can miss the request.

Watch the session's SSE event stream instead, and answer tool calls as they arrive there. The idle webhook is still useful for other waits, such as when the agent needs a new user message.